An IT director at a manufacturer is responsible for software first written before most of his current staff were hired. Leadership wants AI brought into the development process, and one executive suggests starting with the creaky order system that breaks most often.

The authors of Anthropic's article "The path to an AI-native SDLC: where and how to start" (December 17, 2026) would advise against that. They describe a decades-old codebase as "the hardest case we see," and their first instruction is not to start on the most fragile system. Instead, they recommend starting with a small task, such as test coverage, on-call triage or one migration. For the larger job, they point readers to Anthropic's guide to preparing for AI-driven code modernization. The director could begin by adding tests to one steadier component and leave the order system for later.